**What should I put on a portfolio dashboard that I ask Claude to build?**

Claude Academy's portfolio performance review workflow asks Claude for an interactive artifact (the dashboard) with five elements:

- a portfolio summary with weighted returns for each period and performance versus the benchmark
- individual position cards showing total return, consensus rating, forward P/E (price-to-earnings ratio) and recent earnings surprise
- a waterfall chart of each position's contribution to total portfolio return
- a scatter plot of YTD (year-to-date) returns against forward P/E ratios, to identify value opportunities
- drill-down capability, so each holding opens to detailed performance metrics

In the example, this request comes after Claude has retrieved FactSet data for MSFT and AAPL and analyzed it, with the necessary integrations enabled.